The Revealed connector for Claude is read-only. It surfaces account and signal data from Revealed, an account intelligence product for healthcare and life sciences sales teams, into Claude. Its Claude marketplace listing states two limits that go with this design: the connector never writes back to Revealed, and it never touches the user's CRM, email, or calendar.